Pending tool calls on a workflow run's thread need care in a Claude Managed Agents (beta) session with dynamic workflows, because an interrupt cannot be relied on to close them, even though it closes those of other child threads. Runs themselves are not ended by an interrupt, and aiming one at a run's thread stops nothing. The event that these limits apply to is `user.interrupt`.